**`BetaUserProfileEfsProgram`**

`BetaUserProfileEfsProgram` is the object in Anthropic's beta User Profiles API that gives a user profile's standing in Enterprise Frontier Safeguards. Under that program, Anthropic approves the entity the profile represents and may approve any of the program's features. The object carries two fields:

```
features: map[BetaUserProfileEfsFeature]
status: BetaUserProfileProgramStatus
```

Each `BetaUserProfileEfsFeature` in the map is one feature of the program, and `status` records Anthropic's decision on the entity.